**Code review: updating an automation setup for Claude Code 2.1.274**

A pull request moves a team's non-interactive Claude Code job to version 2.1.274 (September 17, 2026). It adds this line to the job's script:

```bash
export CLAUDE_CODE_MCP_STARTUP_WAIT_MS=0
```

It also adds an MCP server entry to `.mcp.json` containing:

```json
"type": "sdk"
```

**Comment 1, on the variable.** This release introduced `CLAUDE_CODE_MCP_STARTUP_WAIT_MS` as a bound on how long the first non-interactive turn waits for MCP servers that are still connecting. With `0` there is no wait, so confirm that the first turn can run without those servers. If the aim was only to remove the delay of up to 2s in `--input-format stream-json` sessions for servers whose tools tool search defers, 2.1.274 already removed it, and those tools show up on a later turn.

**Comment 2, on the entry.** Please remove it. In-process servers can be registered only by an SDK host application, so 2.1.274 began skipping `"type": "sdk"` entries with a warning. Moving the entry to settings, a plugin or an agent file gives the same result.

**Comment 3, on the plugin's large files.** The job uses a plugin that stores files in Git LFS. Plugin and marketplace clones stopped downloading those files in this version and left pointers in their place. Add this step inside the checkout:

```bash
git lfs pull
```

**Comment 4, on the self-hosted runner.** The session lists a read-only repository. If the git host refuses it at the access check, a 2.1.274 runner skips that repository and starts the session anyway, where earlier it failed the start. The job should not treat a successful start as proof that the repository is present.